For a runbook at a music-lesson booking service, a support engineer needs one command that anyone can paste to list what happened in the company's Claude organization during a given hour.

A window poll of the Compliance API's Activity Feed does that in cURL:

```bash
curl --fail-with-body -sS -G \
  "https://api.anthropic.com/v1/compliance/activities" \
  -H "x-api-key: $ANTHROPIC_COMPLIANCE_ACCESS_KEY" \
  -H "anthropic-version: 2026-10-21" \
  --data-urlencode "created_at.gte=2026-04-20T07:00:00Z" \
  --data-urlencode "created_at.lt=2026-04-20T08:00:00Z" \
  --data-urlencode "limit=5000"
```

The key needs the `read:compliance_activities` scope. `created_at.gte` opens the window at 07:00 UTC, `created_at.lt` closes it just before 08:00, and `limit=5000` asks for the largest page allowed. The runbook should tell readers to keep the upper bound at least 1 minute in the past and to check `has_more`, since `true` means the hour might hold more than one page. On Claude Platform on AWS or Claude Models on Google Cloud (Anthropic managed), confirm the base URL and credentials for that platform first.